An editor at a home-gardening blog has a long list of possible search phrases and no way to judge which are worth writing for. The `/seo-audit` skill in Anthropic's Marketing plugin (anthropics/knowledge-work-plugins) assesses each keyword opportunity along set lines. Primary keywords are high-intent terms tied directly to the product or service, and secondary keywords are supporting terms and variations. Search volume signals give relative demand as high, medium or low, based on available data. Keyword difficulty rates how competitive a term is: easy, moderate or hard. Long-tail opportunities are specific, lower-competition phrases with clear intent. Question-based keywords are "how to", "what is" and "why does" queries that mirror People Also Ask results. With these labels, the editor can spot a specific question-style phrase rated easy and weigh it against a broad term rated hard.